**Finding out what a Claude Tag channel manager changed**

An admin who wants to trace a channel being assigned to a manager role, a credential being changed, or a setting being saved on a Slack channel's Configure page won't find it at `claude.ai/admin-settings/claude-tag/audit`. That address is the Claude Tag **Activity** page, and its scope is scheduled work, memory, and network events. Channel manager events go to a different record, the organization's audit log, and the way to read that log is the Compliance API.